**Q: What are the possible permission settings for a tool like bash when reading an agent in Terraform?**

There are three: `always_allow`, `always_ask` and `auto`. In the Anthropic Terraform provider's `anthropic_beta_agent` data source, which retrieves a Claude Managed Agents agent, the permission policy for tool execution appears as `permission_policy`, for example at `tools.agent_toolset_20260401.configs.bash.permission_policy`. Its nested schema lists those three options, each a read-only nested Attributes object, not a string value. The `permission_policy` of the `edit` tool and that of the `glob` tool list the same three options under their own paths. The provider is in public beta.